An estimate worked out on unreconciled books is still a number that the business owner will send to the IRS. That reasoning is why one skill in Anthropic's small-business plugin (GitHub repository anthropics/knowledge-work-plugins) requires the books to be handled first and the tax materials second, and treats the sequence as a dependency rather than a choice. The skill is tax-prep.